**`user.define_outcome` and `eager_input_streaming` in a bundled skill**

For Managed Agents work that is shaped around a deliverable, one of Claude Code's bundled skills begins with `user.define_outcome`. For custom tools that stream, the same skill turns on `eager_input_streaming`. These two behaviors came in with Claude Code 2.1.271, and the skill that was updated to include them is `claude-api`.